Yesterday a team lead at an insurance software firm invited four analysts to the firm's Claude Console organization. Today he is keeping a sticky note of who he invited and messaging each person to ask whether they have joined yet.

The Members list in the Claude Console already shows this. After an organization Admin clicks "Send Invites," each newly added user receives an invite by email and appears on the Members list with a "Pending" badge. To see which invitations are outstanding, he can open the Members page at platform.claude.com/settings/members and look for that badge beside the analysts' entries. Anyone marked "Pending" should look in their email for the invite, since that is how the invitation is accepted. They have three weeks to accept it before it expires.